**Reusing existing credential tooling with a Claude Desktop on 3P gateway**

Some organizations already own a tool that fetches a credential for their self-hosted LLM gateway. Claude Desktop on third-party (3P) can take advantage of that by getting its gateway credential from an executable at runtime. The executable's job is to write the credential to stdout. This mechanism is called a credential helper, and its configuration key is `inferenceCredentialHelper`.